Housekeeping tasks do not have to light up an application's activity indicator. Since release 0.3.247, the Claude Agent SDK for TypeScript has offered a marker that lets hosts filter such tasks out. It was added to the task entries of three messages: `task_started`, `task_notification` and `background_tasks_changed`. The marker is a flag called `ambient`, and because it is optional, an entry may not include it.